# Trade-off study: a Rust command-line tool whose users bring a Bedrock bearer token

A small Rust tool sends prompts to Claude Opus 5.5 through Claude in Amazon Bedrock, the Messages API on the `bedrock-mantle` endpoint. Two client designs are possible.

**Option A: the Bedrock Mantle client** from the `anthropic` crate.

```rust
use anthropic::{
    platforms::bedrock_mantle,
    types::messages::{MessageCreateParams, MessageParam},
};

let client = bedrock_mantle::ClientBuilder::from_env()
    .region("us-east-1")
    .build()?;

let question = MessageParam::user("Hello, Claude");
let params = MessageCreateParams::new("anthropic.claude-opus-5-5", [question], 1024);
let message = client.messages().create(params).await?;
println!("{}", message.text());
```

`MessageCreateParams::new` takes the model ID, the messages and the maximum token count, and `message.text()` yields the reply. This client can also sign requests with SigV4, the AWS request-signing scheme.

**Option B: the standard client.** Start from `Client::builder()`, pass `https://bedrock-mantle.us-east-1.api.aws/anthropic` to `.base_url()` and pass the bearer token to `.api_key()`. The general URL form is `https://bedrock-mantle.{region}.api.aws/anthropic`. This works for bearer tokens alone and rules out SigV4.

Option B ports to other languages under other names. Go combines `anthropic.NewClient()` with `option.WithBaseURL()` and `option.WithAPIKey()`. Java calls `.baseUrl()` and `.apiKey()` on `AnthropicOkHttpClient.builder()`, and C# sets `BaseUrl` and `ApiKey` on `AnthropicClient`. PHP's `Anthropic\Client` takes `baseUrl` and `apiKey`, whereas TypeScript's `Anthropic` takes `baseURL` and `apiKey`. Python's `Anthropic` and Ruby's `Anthropic::Client` both use `base_url` and `api_key`.

**Outcome.** Option B is enough while every user holds a bearer token. Option A is required as soon as any user needs SigV4.